# Decision Guide: How Did My Claude API Stream Fail?

A streaming request made through a Claude API SDK can fail in three ways. The moment of failure decides which handler applies. Python names are used below unless another language is given, and the latest SDK version is assumed.

**Did the request fail before streaming began?**
The ordinary SDK errors apply, the same ones a non-streaming call raises. Code can match on an error code's class, on an HTTP status, or on `anthropic.APIConnectionError`, the class for failures such as timeouts and network problems where no response came back. These errors appear only after any retries made by the SDK have been unsuccessful.

**Did the API report an error after streaming began?**
HTTP 200 has already gone out, so the API places an error event in the stream. The SDK makes no new attempt at the request. Python raises `APIStatusError`, whose `type` identifies the problem. The event may also include an error code, a more specific named reason. To react to the monthly spend cap code, read the code and compare it:

| Language | Read with | Compare to |
|---|---|---|
| Python | `error_code` | `"enforced_spend_limit_reached"` |
| TypeScript | `errorCode` | `"enforced_spend_limit_reached"` |
| C# | `ErrorCode` | `"enforced_spend_limit_reached"` |
| Java | `errorCode().orElse(null)` | `"enforced_spend_limit_reached"` |
| PHP | `getErrorCode()` | `"enforced_spend_limit_reached"` |
| Ruby | `error_code` | `:enforced_spend_limit_reached` |
| Go | `ErrorCode()` | `anthropic.ErrorCodeEnforcedSpendLimitReached` |
| Rust | `error_code()` | `ErrorCode::EnforcedSpendLimitReached` |

**Did the connection drop partway through?**
There is no error event to inspect. The `anthropic.APIConnectionError` branch is not guaranteed to catch this failure, so consult the error types of the SDK in use to learn what does.